The cursor-driven incremental pattern for Anthropic's Compliance API Activity Feed works by saving a cursor from one response and sending it on the following request. A cursor is an opaque string, so pass it unchanged and never parse it. Choose this pattern when you have a durable place to keep the cursor between runs, want the lowest latency from activity to ingestion and want to avoid re-reading pages you already drained. In this cURL call, `before_id` holds the `first_id` of an earlier response:

```bash
curl --fail-with-body -sS -G \
  "https://api.anthropic.com/v1/compliance/activities" \
  -H "x-api-key: $ANTHROPIC_COMPLIANCE_ACCESS_KEY" \
  -H "anthropic-version: 2026-10-21" \
  --data-urlencode "limit=5000" \
  --data-urlencode "before_id=activity_01DeFgHjKmNpQrStUvWxYzAb"
```